An organization that sends Claude for M365 inference through its own LLM gateway allowlists that gateway's URL. An organization whose add-in calls Amazon Bedrock itself has two steps to permit: trading a Microsoft Entra ID token for temporary Bedrock credentials through AWS STS at `sts.amazonaws.com`, and running inference at `bedrock-runtime.<region>.amazonaws.com`, where `<region>` stands for the AWS region it configured. That second arrangement is the Bedrock direct connection path.